Case resolution rates and customer satisfaction scores were the measures on which one company found a consistent winner after testing several model providers side by side. The company said it made its choice purely on the data. The winner was Anthropic's Claude, with no specific version given, according to the company's testimonial on the Claude Platform page.